Who decides when an agent's tool call stops and waits for permission? In Claude Managed Agents (beta), the application does. Either a person is asked, or a rule that the developer wrote gives the verdict. If the session runs with no one watching, the answer should be a denial, and saying yes to all paused calls is never the right policy. In the event-streaming loop built with the Anthropic Rust SDK, this logic goes in a developer-written function called `approve`, which receives the tool's name and its input.